**Who can read the labels we put on claude.ai projects? Only admins?**

*I'm naming our first project tags in Claude Enterprise and figured they'd live in some admin-only corner.*

They don't. Both halves of a project tag are visible to everyone in your Claude Enterprise organization: the tag key name (the category you report on, such as `cost_code`) and the value (the code itself, such as `CC-4410`). That holds even though an organization owner creates the tag keys and your own systems can set values through the Admin API, which is in beta for project tags. Pick names and values that any member could read without harm, and leave sensitive information out of both.